**I upgraded from Claude Haiku 4.5 to Claude Haiku 5.5 and my tuned `temperature` is now rejected. I thought only Opus had that restriction?**

It applies beyond Opus. Claude Haiku 5.5, Claude Sonnet 5, Claude Sonnet 5.5 and Claude Sonnet 5.6 all reject non-default values of the sampling parameters `temperature`, `top_p` and `top_k`. Haiku 4.5 accepts them on API version `2023-06-01`, which explains why your tuned value worked before the switch. Remove the setting from requests to Haiku 5.5.

The Opus rule you remember is a stricter one: Claude Opus 4.7 and later return a 400 whenever a request carries one of the three, even at its default value. On API version `2026-10-21` the distinction disappears, since the Claude API rejects all three on every model.